Where should the list of workers go when one agent is meant to farm tasks out to others? In the Claude Managed Agents beta, developers commonly guess that it is sent when the session starts, through `sessions.create()`, or that each worker is declared as an entry in `tools[]`. Neither guess is right. That list, called the roster, is configured on the coordinator (the delegating agent) itself, and the place for it is the agent's top-level `multiagent` field.